The beta 1M token context window covered three models as of February 5, 2026. Claude Opus 4.6 was added that day, joining Claude Sonnet 4.5 and Claude Sonnet 4. The context window is the amount of tokens a model can work with in a request. Under that release, a Claude API request exceeding 200k input tokens was charged at long context pricing.